The binding cost driver of an agent run is whatever actually determines its per-run cost, and for a Claude agent that can be turn count and context growth instead of the prompt's opener text. Turn count is the number of turns a run takes; context growth is the accumulation of content across them. One measured cost-reduction case showed this: all of a dated opener's scaffolding was deleted and the result was no savings, because those two factors, not the opening instructions, bound the cost.